# How to compare active Claude Code users across surfaces

An entrypoint is the surface on which a Claude Code session runs, such as the interactive CLI or the Code tab in Claude Desktop. OpenTelemetry data from Claude Code can show how many people use each one.

**1. Add the entrypoint attribute.** Enable telemetry, choose exporters, and turn on the variable that attaches `app.entrypoint` to metrics and events:

```bash
export CLAUDE_CODE_ENABLE_TELEMETRY=1
export OTEL_METRICS_EXPORTER=otlp
export OTEL_LOGS_EXPORTER=otlp
export OTEL_EXPORTER_OTLP_PROTOCOL=grpc
export OTEL_EXPORTER_OTLP_ENDPOINT=http://localhost:4317
export OTEL_METRICS_INCLUDE_ENTRYPOINT=true
claude
```

**2. Pick the data to count.** Use `claude_code.user_prompt` events. If your setup exports metrics only, use the `claude_code.token.usage` metric.

**3. Group the entrypoints.** The value `cli` stands for interactive CLI sessions. For the Claude Desktop Code tab, combine three values into one group: `claude-desktop`, `claude-desktop-3p` and `remote_desktop`.

**4. Count distinct people.** Within each entrypoint or group, count the distinct values of `user.account_uuid`.

**5. Note the gaps.** Sessions with no Claude account have no `user.account_uuid`, and in Claude Tag channel sessions the attribute doesn't identify people.

Don't substitute `claude_code.session.count` for this procedure. That metric rises each time the same person opens another session, and it also rises for a session in which no prompt is ever submitted. Neither case adds an active user, so a session total can grow while the number of active people stays the same.